**Q: How do I swap the environment key for my Claude Managed Agents sandboxes on Kubernetes? Do I have to restart every sandbox pod?**

Only the dispatcher needs a restart, because it is the key's only reader in a `cma-sandboxes` install. Start by creating a new key for the same environment in the Console. Then replace the key in the `cma-environment` Secret and restart the `cma-dispatcher` deployment:

```sh
kubectl -n cma create secret generic cma-environment \
  --from-literal=ANTHROPIC_ENVIRONMENT_KEY="$NEW_KEY" \
  --from-literal=ANTHROPIC_ENVIRONMENT_ID="$ENV_ID" \
  --from-literal=ANTHROPIC_BASE_URL="$BASE_URL" \
  --dry-run=client -o yaml | kubectl apply -f -
kubectl -n cma rollout restart deployment/cma-dispatcher
```

Leave the old key valid for now. Revoke it once the sessions that started under it have gone idle, since the session tokens their sandboxes hold were issued under that key and revoking early can cost them their work in progress.